**Q: I lost the token we stored in a Claude Tag bearer credential. If I send a harmless update like a rename, the response should echo the token back in `auth`, right?**

Don't count on that. In Anthropic's example response for Update Bundle Credential, a beta endpoint of the Claude API, a bearer credential's `auth` object looks like this:

```json
{
  "headers": [
    {
      "name": "Authorization"
    }
  ],
  "type": "bearer"
}
```

Each header is listed by `name` only, and its secret value is not shown. A bearer credential sends fixed headers to an outside service, each replacing a header of the same name that the session sent. The response tells you that the credential's type is `bearer` and that it sets `Authorization`, but it doesn't reveal the token.